An attorney serves and files; the charting tool only drafts. That division applies to every patent claim chart and civil element chart produced by `/claim-chart` in Anthropic's claude-for-legal `litigation-legal` plugin. Among the things the skill lists as outside its scope is this one: "It does not serve, file, or sign anything."